**`create` through `delete`: the store API at a glance**

`create` makes a Claude Managed Agents memory store (beta), which holds information that an agent carries between sessions. Five more operations apply to the store as a whole: `retrieve`, `update`, `list`, `archive` and `delete`. The last two can't be reversed. `archive` goes one way and leaves the store read-only, whereas `delete` is permanent and removes the store's memories and versions along with it.